**FAQ: can my account get an Anthropic Admin API key?**

*What would I use one for?*
An Admin API key or token lets software administer your organization. Depending on which credential it holds, a program can handle members, invites, and workspaces (Admin API), read activity records (Compliance API), or produce usage and cost reports (Usage and Cost Analytics API).

*I signed up for the Claude Console as an individual. Can I create a key?*
No. Individual Console accounts can't create Admin API keys. Set up an organization first if you want to use the Admin API.

*I belong to a Console organization. Is membership enough?*
Creating a Console Admin API key takes the admin role in that Claude Console organization.

*My company manages its organization at `claude.ai`. Do the Console credentials apply?*
That is a Claude Enterprise organization, and its credential is an Enterprise Admin API key. Such a key reaches what its scopes allow. The Console Admin API key and the token with the `org:admin` scope are for organizations managed at `platform.claude.com`, where each one reaches the whole organization.

*We run on Claude Platform on AWS. Which Admin API key do we need?*
None. Use the credentials of that platform in place of an Admin API key.

*Is Google Cloud the same?*
For Claude Models on Google Cloud (Anthropic managed), yes: that platform's own credentials take the place of an Admin API key there too.